**Code review: summarizing models from the Claude API's beta List Models response**

The submitted Python function receives one entry from the `data` array of `GET /v1/models`, parsed into a dictionary.

```python
def summarize(m):
    return {
        "family": m["id"].split("-")[1],
        "can_run_code": m["capabilities"]["code_execution"]["supported"],
        "output_cap": min(m["max_input_tokens"], 8000),
        "fallbacks": m["allowed_fallback_models"] or "any",
    }
```

**Family.** Parsing the `id` is the wrong method. The `line` field names the model line (`haiku`, `sonnet`, `opus`, `fable` or `mythos`, with more possibly added later), giving `opus` for Claude Opus 4.5 and Claude Opus 4.6 alike. A `null` means that the model has no line.

**Code execution.** The top-level `capabilities.code_execution` answers a different question: whether code running in the code execution tool can call the request's other tools, as in programmatic tool calling and dynamic filtering for web search and web fetch. Support for the tool itself is in `capabilities.server_tools.code_execution`. The function must also survive `capabilities` being `null`.

**Token cap.** `max_input_tokens` is the input context window size. The ceiling for the `max_tokens` parameter is the field named `max_tokens`. Both fields are nullable, so `min` can fail.

**Fallbacks.** `allowed_fallback_models` holds the IDs that this model accepts as `fallbacks[i].model` on the Messages API. An empty list does not mean "any". It means that `fallbacks` is unsupported when this model is the primary.

```python
def summarize(m):
    caps = m["capabilities"]
    cap = m["max_tokens"]
    return {
        "id": m["id"],
        "label": m["display_name"],
        "family": m["line"],
        "can_run_code": caps["server_tools"]["code_execution"]["supported"] if caps else None,
        "output_cap": None if cap is None else min(cap, 8000),
        "fallbacks": m["allowed_fallback_models"],
    }
```

The revision adds the unique `id` and the human-readable `display_name`. It skips `type`, which is `"model"` on every entry.